A test engineer must confirm that a newly built tracker works from start to finish and wants scripts a person can follow in order. The Canopy build plan, for a JIRA-like app in Anthropic's archived riv2025-long-horizon-coding-agent-demo repository, holds such scripts in `<final_integration_test>`: numbered step-by-step scenarios that use sample projects. The first, "First-Time User: Create Project and First Issue", creates "My First Project" with key "MFP", adds an issue by clicking "Create issue" or pressing C, and verifies that MFP-1 appears in "To Do". The second, "Sprint Planning Workflow", creates "Sprint Test" with key "SPR" and 5 issues. The tester drags 3 from the backlog into "Sprint 1", clicks "Start Sprint", moves issues on the board to Done, clicks "Complete Sprint" and verifies that the completion dialog shows stats.